**Q: I'm still on a retired model in Claude Code. I'm guessing it stays visible in `/model` even though other retired ones are gone?**

You guessed right. Claude Code 2.1.336 changed the `/model` command to leave out retired models, with one exception: the model in use. If your session is running on a retired model, `/model` still lists it. Any other retired model is left out. So when a model you remember is missing from `/model` in version 2.1.336, one possible reason is that it has been retired and is not the one you are using.